Without `store.backend: postgres`, a self-hosted Claude Managed Agents server has one file store option for the Files API: `directory`, which is for servers on one host. The three other options, `azure`, `gcs`, and `s3`, all depend on `postgres`. Some option must be chosen explicitly, because none is selected by default and the Files API stays off until one is. The choice goes in `files.store.backend`, or `CMA_FILES__STORE__BACKEND` as an environment variable.